A hobbyist named Joaquín is writing a small weather server and has reached the handler that tells clients what the server is. He needs to see what a reply should look like.

Under the Model Context Protocol (MCP) specification version 2026-07-28, that handler answers `server/discover`, and a response looks like this:

```json
{
  "jsonrpc": "2.0",
  "id": "discover-1",
  "result": {
    "resultType": "complete",
    "supportedVersions": ["2026-07-28"],
    "capabilities": {
      "tools": {},
      "resources": {}
    },
    "_meta": {
      "io.modelcontextprotocol/serverInfo": {
        "name": "ExampleServer",
        "version": "1.0.0"
      }
    },
    "instructions": "This server provides weather and resource utilities.",
    "ttlMs": 3600000,
    "cacheScope": "public"
  }
}
```

`supportedVersions` names the protocol versions on offer, and `capabilities` here declares tools and resources. The `serverInfo` entry inside `_meta`, which servers SHOULD include, gives the software's name and version. `instructions` is optional guidance for LLMs. The operation supports caching, and this example carries `ttlMs` and `cacheScope`. Joaquín fills in his own server's details.